**Q: How do I strip a setting from the retry only? My primary Claude model accepts it, but the backup returns a 400.**

Set that field to `null` on the fallback entry, meaning the backup model's item in your fallback list. A `null` removes the field, and any other value replaces it. The 400 error names the field to change.

This comes up because client-side fallback, the beta SDK middleware that retries refused requests, resends your original settings, and the fallback model might not accept all of them.

Two cautions apply. In a stream, the TypeScript, C#, Java and Ruby SDKs apply only `model` and `speed` from an entry. Also, `thread_fingerprint_mismatch` is a separate case that follows the middleware's guidance for message threads.